**Q: Volumes from quiet sessions are piling up in our cluster. Shouldn't they expire after a week? (Self-hosted Claude Managed Agents, Kubernetes.)**

The 7-day expiry for idle sessions is how the Docker Compose stack behaves. Kubernetes works differently: each session has its own `/workspace` volume, and that volume stays until the session ends or until the session passes an idle limit that you set.

If you haven't set such a limit, a session that is merely idle keeps its volume, even though its sandbox has stopped. To bring the count down, set an idle limit or free the volumes of sessions you no longer need. The `CMA_SANDBOX_WORKSPACE_KEEP` variable in `.env` is the Docker Compose control for this.